A series of tokens is what Claude receives once the text it has been given to evaluate is encoded. The text starts as a series of characters and is converted into tokens, the smallest individual units of a language model, for the model to process. Someone interacting at the "text" level typically does not see them. They become relevant when you examine the exact inputs and outputs of the model.